Contract text, messages from counterparties and comments in the contract lifecycle management system (CLM) all count as untrusted input in Anthropic's Renewal Watcher template, part of anthropics/claude-for-legal. The design isolates the work into three tiers and lets a single tier handle such documents. That tier is limited to `Read` and `Grep`, connects read-only to ironclad and gdrive (imanage stays off by default), and hands back JSON that is capped in length and validated against a schema. The worker filling this role is `repo-reader`.